Requests that carried `X-Api-Key: <key>` together with `Authorization: Bearer <token>` came from v1 Python clients for the Claude API that were given both values. The `anthropic` package v2 rejects that construction. What v1 refused was a smaller case, two of `credentials`, `config` and `profile`, and it reported that with `TypeError`. In v2, the line below fails with `ValueError`.

```python
client = Anthropic(api_key=key, auth_token=token)
```